**Am I right that the claude-quickstarts openshell-policy project runs its tools in a container to get OpenShell working on Docker Desktop?**

Yes. The project runs the NVIDIA OpenShell gateway with host networking (`network_mode: host`), configured in `stack/openshell/docker-compose.yml`. The CLI, the prover and agentpolicy run in an ops container beside the gateway, through `scripts/ops`. The arrangement works around what the project saw on OpenShell 0.1.2 with Docker Desktop for macOS: sandbox supervisors dialed the gateway on the Linux VM's loopback, so the gateway had to sit on the VM's host network, where the Mac itself could not reach it. Containers on the same network can reach it, which is why the tools run in one.